**Claude Fable 5.1: how much carries over from Claude Fable 5**

Claude Fable 5.1 accepts the prompts written for Claude Fable 5, and those prompts should perform well with no edits. The two models don't behave identically, however. A handful of differences show up in areas such as effort, progress updates, tool-call batching, writing style, and file edits. The practical method is to run the existing prompt, note what looks different, and address only that symptom. Anthropic's prompting patterns for these differences apply to Claude Mythos 5.1 as well as Claude Fable 5.1.